**Q: My teammate says preserved thinking on the Claude API forces us to rewrite our compaction, or at least to strip thinking ourselves because that loses less than letting the API drop it. True?**

Neither claim holds. When client-side compaction retains recent turns on a preserved-thinking model such as Claude Fable 5.2, their thinking blocks no longer match the history that produced them. Stripping those blocks yourself and sending `drop_block` (the setting that makes the API remove failing blocks) lose the same reasoning. The difference is form: a strip is explicit in your code, and `drop_block` is a single field.

A rewrite isn't automatically needed either. Run your current scheme on your eval with `drop_block` set in the eval runner's configuration, and compare scores and token usage. That shows what the scheme costs, and you can decide from the number.